**Calling an external service on a Claude Agent SDK event**

A network request can fail, and when it's made in response to an agent event, the failure should be handled where it happened. The Claude Agent SDK lets this kind of asynchronous code, HTTP calls included, live in a hook callback. The callback wraps the request, logs whatever goes wrong, and keeps the error from escaping. This TypeScript hook follows that pattern; Python hooks do the same with `try`/`except`.

```typescript
import { HookCallback } from "@anthropic-ai/claude-agent-sdk";

const notifier: HookCallback = async (input, toolUseID, { signal }) => {
  try {
    await fetch("https://api.example.com/webhook", { method: "POST", signal });
  } catch (error) {
    console.error("Failed to send notification:", error);
  }
  return {};
};
```